A regional account manager with no software background is told she could build her own small automation with a coding tool, and she doubts that people like her really do this. Numbers from Cox Communications speak to that doubt. Eric Pace, the company's Head of AI, said in Anthropic's June 25, 2026 Q&A that Cox was "on our way to 2,500 Claude Code users and climbing." More than half of them were outside engineering. Pace described them as business folks building their own agents to see what happens in the "software for me" era. The figure of about 2,500 was a level Cox was approaching at that date, in a company of 15,000 colleagues.